**I suspect the preserved thinking stuff doesn't even apply to my app. Does the migration check that before diving in?**

It does, as its very first action. `/claude-api preserved-thinking-migration`, a subcommand of the `claude-api` skill in Claude Code, opens with a step called Scope. Scope checks whether your integration is affected by preserved thinking, the rule that a `thinking` block is valid only while the `system` prompt, `tools` and earlier messages stay unchanged. After that, it sends three test requests to confirm that the API reports a deliberate edit. Those three are real Messages API requests, billed at the model's normal rates. The skill states the cost and asks for your approval before sending them.